**A friend told me Claude wrote Anthropic's terms of service. Is that really true? It sounds like a joke.**

Your friend's version overstates what Anthropic said, though Claude did play a part. For the update to its Consumer Terms of Service that took effect on April 15, 2024, Anthropic reorganized and simplified the terms, and it described doing this "with some help from Claude." Anthropic presented itself as the one making the revision, with Claude assisting.

The goal was to make the terms easier to understand. Anthropic labeled this change "enhanced clarity" and listed it among the four key changes in that update, alongside a revised definition of "Providers" and clarified terms on software updates and open source software.